**First time setting this up. Where in Claude Desktop do I point it at Google Cloud?**

For Claude Desktop on 3P with Google Cloud's Agent Platform (formerly Vertex AI), work on an evaluation device and use the in-app configuration window:

1. Open **Developer > Configure Third-Party Inference…**.
2. Find the **Connection** section and set **Inference provider** to **Vertex AI**. The option carries the older product name.
3. Complete the **Vertex AI credentials** card with the values for the authentication approach you picked.
4. Under **Models**, add one or more **Model list** entries. At least one is needed, and each uses the publisher model ID, for example `claude-sonnet-5`.

Once these are filled in, **Export** creates the file that you deploy to other devices with MDM.